**`pipeline.py`, `repo.py` and `solo.py` in pr-review-crew**

`pipeline.py` is the file in the pr-review-crew quickstart (anthropics/claude-quickstarts) that holds the review crew's steps, their setups and the command line. It is the script you run from a repository's root:

```bash
python /path/to/pipeline.py --repo . --base origin/main --head HEAD
```

`repo.py` handles the pull request, its copies, its diff and settings, and what each agent reads. `solo.py` is the one-session setup.